An online auction house has Claude write lot descriptions. Its Rust service currently turns each failure into a string and searches it for the word "rate" to decide whether the seller should see a "busy, try shortly" notice. The check is brittle.

The Anthropic Rust SDK, which is in beta, makes this a typed match. A failed call returns a `CallError`, and the `CallError::Api` variant holds errors that come from the Claude API. Comparing `error.kind()` with `ApiErrorKind::RateLimit` picks out a rate limit, and a final arm passes every other failure to the caller:

```rust
match client.messages().create(params).await {
    Ok(message) => println!("{}", message.text()),
    Err(CallError::Api(error)) if error.kind() == ApiErrorKind::RateLimit => {
        eprintln!("Rate limited: {error}");
    }
    Err(error) => return Err(error.into()),
}
```

By default the SDK retries a 429 up to two times on its own.